A graduate student notices that a saved note gives the wrong title for her thesis. She wants to fix the wording herself, look over everything else that is stored, and know how to cut the link to Claude if she stops using it after graduation.

For users of the Configure Memory plugin, the place for all of this is configure.dev. There she can see anything in her Configure profile, which is the store of memories that goes with her between AI assistants. She can edit an entry, such as the thesis title, or delete it. The same site lets her disconnect Claude. In a chat, Claude can delete a memory that it saved, while the controls on configure.dev reach anything in the profile.